**Quick check: if I hit a bug in one of the skills Anthropic publishes, I post it in the Discord, right?**

Not according to Anthropic's Complete Guide to Building Skills for Claude, which sends bug reports to GitHub. The skills that Anthropic has created, which you are free to customize, live in the public repository anthropics/skills, and bugs belong in that repository's GitHub Issues at anthropics/skills/issues. A report should give three things: the skill name, the error message and the steps to reproduce the problem. The Claude Developers Discord has a different job. Its community forums are where the guide directs general technical questions.